**Q: I'm a bench biologist and have honestly never touched an AI tool. I assume the Claude Academy science course is really meant for the bioinformatics crowd who already code?**

That assumption is wrong. AI Fluency for Scientists, a beta course on Claude Academy, is written for working scientists in the life sciences, and it names bench, computational and clinical scientists alike as its audience. No AI experience is needed, so a bench biologist starting from zero is squarely within the group it was made for. The lessons are short, at 2 to 7 minutes each. Most of them are hands-on exercises that you carry out in Claude, so you learn mainly by trying things yourself.